A plugin author wants a session that is about to end to take another turn on the same instructions, and she asks what a hook has to print to make that happen.

The ralph-loop plugin for Claude Code shows the answer at the end of `hooks/stop-hook.sh`. When the loop should continue, the script outputs a JSON object built with `jq -n`:

```bash
jq -n \
  --arg prompt "$PROMPT_TEXT" \
  --arg msg "🔄 Ralph iteration $NEXT_ITERATION" \
  '{
    "decision": "block",
    "reason": $prompt,
    "systemMessage": $msg
  }'

exit 0
```

`"decision": "block"` blocks the exit. `"reason"` carries `PROMPT_TEXT`, the markdown body of the state file `.claude/ralph-loop.local.md`, and this feeds the prompt back. `"systemMessage"` holds the label "🔄 Ralph iteration $NEXT_ITERATION", where `NEXT_ITERATION` is the current `iteration` value plus one.